A graduate student writing a lecture recorder in C++ is unsure when his program is actually inside the Zoom call and can start grabbing video. The Zoom Meeting SDK for Windows reports this to a listener class derived from `IMeetingServiceEvent`, through `onMeetingStatusChanged(MeetingStatus status, int iResult)`. The example in the zoom-meeting-sdk-windows skill handles three statuses:

```cpp
void onMeetingStatusChanged(MeetingStatus status, int iResult) override {
    if (status == MEETING_STATUS_CONNECTING) {
        if (onMeetingJoined) onMeetingJoined();
    }
    else if (status == MEETING_STATUS_INMEETING) {
        if (onInMeetingCallback) onInMeetingCallback();
    }
    else if (status == MEETING_STATUS_ENDED) {
        if (onMeetingEnded) onMeetingEnded();
    }
}
```

Despite the name `onMeetingJoined`, the connecting status means the program is still joining, and that callback prints "Joining meeting...". His capture code belongs under `MEETING_STATUS_INMEETING`, where the skill says to start raw data capture. `MEETING_STATUS_ENDED` signals that the meeting is over.